**Q: Which file types does Zoom mention for Scribe, and is anything said about rate limits on batch jobs?**

Zoom's docs for AI Services Scribe call out four audio and media formats: `WAV`, `MP3`, `M4A` and `MP4`. On rate limits, the OpenAPI description labels the batch job rate limit as `LIGHT`. Both points come from the constraints that the Zoom plugin's Scribe API reference observed in Zoom's own materials, namely the Scribe docs overview at https://developers.zoom.us/docs/ai-services/scribe/ and the OpenAPI JSON at https://developers.zoom.us/api-hub/ai-services/methods/endpoints.json. The Zoom plugin is a partner-built plugin in Anthropic's knowledge-work-plugins GitHub repository.